**Design note: where content types and system-only fields went in the Claude PHP and Ruby SDKs**

When `MessageParam` and `BetaMessageParam` became unions of one class per role for Claude API version `2026-10-21`, several names nested under them moved. The PHP SDK release for that version and v2 of the Ruby SDK relocated them along the same lines.

**Content types for messages became top-level names.**

| SDK | Old name | New name |
| --- | --- | --- |
| PHP | `MessageParam\Content` | `MessageContentParam` |
| PHP | `BetaMessageParam\Content` | `BetaMessageContentParam` |
| PHP (PHPStan type) | `ContentShape` | `MessageContentParamShape` |
| Ruby | `MessageParam::Content` | `MessageContentParam`, or `SystemMessageParam::Content` for a system message |
| Ruby | `BetaMessageParam::Content` | `BetaMessageContentParam`, or `BetaSystemMessageParam::Content` for a system message |

In Ruby, names beginning with `Beta` sit under `Anthropic::Beta` and the rest under `Anthropic`. Ruby's `Role` enum modules did not go away.

**Two beta fields moved to the system class.** PHP's `clearAt` and `outputConfig`, spelled `clear_at` and `output_config` in Ruby, now belong to `BetaSystemMessageParam` and to no other role. The related enum went with them: PHP code uses `BetaSystemMessageParam\ClearAt` in place of `BetaMessageParam\ClearAt`, and Ruby code uses `BetaSystemMessageParam::ClearAt` in place of `BetaMessageParam::ClearAt`.

**Old code shows different symptoms.** In PHP, `BetaMessageParam::with()` discards `clearAt` and `outputConfig` when the role is user or assistant, so the returned object does not carry them. In Ruby, code that loops over a conversation and calls `clear_at` or `output_config` on every message used to receive `nil` for user and assistant turns. Under v2 those calls raise a `NoMethodError`, so such a loop should read the fields only from beta system messages.